**Q: How sensitive is the environment secret for Claude Code self-hosted runners, and where should it live?**

Very sensitive: the environment secret can register runners and pick up any session queued on the environment. Keep it off hosts that run sessions. The preferred layout is on-demand runners that start on a different host from the orchestrator that launches them, which leaves the secret on the orchestrator host. If you run a fixed fleet instead, assume every session can read the environment-secret file, and rotate the secret after any suspected session compromise. Claude Code self-hosted environments, which run cloud sessions on runners inside your network, are in public beta on Team and Enterprise plans.